The MCP connector's `mcp-client-2026-09-15` beta header, paired with `inline-tools-2026-09-15`, extended inline tool definitions on the Claude API on September 22, 2026. With both headers present, the definition carried by a `tool_addition` block in a mid-conversation system message could be an MCP toolset. The response then records the tool list fetched from each server in an `mcp_tool_listing` block. Sending that block back on a later request pins the list.